**Design note: what SEP-2567 changes in MCP, and which part is normative**

SEP-2567 ("Sessionless MCP via Explicit State Handles", Final, created 2026-03-11) lists three changes to the Model Context Protocol (MCP). They do not carry equal weight.

*Removal of sessions.* The `Mcp-Session-Id` header goes away, and the spec text on session lifecycle and session-scoped behavior is deleted. The protocol becomes sessionless at every layer. This removal is the normative content of the proposal.

*Session-independent lists.* Once no session exists, the results of `tools/list`, `resources/list` and `prompts/list` have no per-session or per-connection scope to depend on. This is a consequence of the removal. Lists are not frozen, since a server deployment or an auth change can still alter them.

*Explicit state handles.* A handle is an identifier that a creation tool returns and later tool calls accept. The spec documents and recommends handles as a tool-design pattern, much as it might document pagination or error-message conventions. It does not implement them. They are guidance that fills the gap left by sessions.

Two neighboring proposals cover related ground:

| Proposal | Responsibility |
| - | - |
| SEP-2575 | Removes the `initialize` handshake and explicitly defers session removal to SEP-2567 |
| SEP-2567 | Removes sessions and the `Mcp-Session-Id` header |
| SEP-2549 | Specifies caching and invalidation mechanics for lists that change |

An implementer asking when a cached tool list becomes stale should therefore look to SEP-2549, and one asking about the handshake should look to SEP-2575. SEP-2567 does not reflect protocol changes made after it was finalized, so the current specification is authoritative.